The head of growth at a large consumer brand is willing to hand a big advertising budget to an automated system but wants to know how long it takes to match what an experienced team earns. Advolve, whose digital marketing platform uses Claude as its central orchestrator, made a specific claim on this. Co-founder João Sobreira said: "Our platform achieves human-level ROAS when managing multi-million dollar budgets in under 30 days." ROAS stands for return on ad spend. The statement has three parts worth noting: the benchmark is human-level performance, the budgets in question are multi-million dollar ones, and the time frame is less than 30 days. It is Sobreira's own claim about Advolve's platform.